**The vendor-check skill: purpose and structure**

Among the skills in the Legal Productivity Plugin, which Anthropic publishes in its GitHub repository anthropics/knowledge-work-plugins, vendor-check answers one question: which agreements already exist with a given vendor, and in what state are they? The skill searches connected systems, namely contract lifecycle management (CLM) software, the customer relationship management (CRM) system, email, document storage and chat, and pulls the results into one consolidated view of the legal relationship. That view includes a gap analysis and a list of upcoming deadlines.

Three situations call for it. The first is onboarding or renewing a vendor. The second is wanting a single picture of what has been signed and what is missing, such as a master services agreement (MSA), a data processing agreement (DPA) or a statement of work (SOW). The third is checking for expirations that are drawing near and for obligations that survive an agreement's end.

The skill lays out its work as six steps for Claude to follow:

1. Identify the vendor.
2. Search the connected systems.
3. Compile the status of each agreement.
4. Perform a gap analysis.
5. Generate a report.
6. Handle any missing sources.

A limit is stated near the top of the skill. The command assists with legal workflows but does not provide legal advice, and its agreement status reports should be verified against the original documents by qualified legal professionals.